Some content reaches your bucket already encrypted. In a Claude Platform workspace that uses customer-owned storage along with a customer-managed key (CMEK), Anthropic applies the CMEK to this content before the write, and your storage service then adds its own layer using the bucket's key. The state of the bucket's key makes no difference once the CMEK stops working, since Anthropic can't decrypt the stored content from then on. The data type handled this way is Sealed Safety Data.